**Managed settings through macOS plist or Windows Registry**

Managed settings in Claude Code gained two new delivery routes in version 2.1.51, dated February 24, 2026. On macOS they could be set through a plist, and on Windows they could be set through the Registry. The change covered those two operating systems, each with its own mechanism.